**Showing hidden startup notices in Claude Code**

Some of the notices that Claude Code has at startup can be hidden from view. A person who wants to read those hidden notices can bring them up from the keyboard by pressing Ctrl+O. The ability to reveal them with that shortcut was listed among the additions in the November 16, 2026 release, Claude Code 2.1.326.